In a `manual` marketplace, ownership decides whether the Claude Plugins API can store a new plugin version. An organization-owned plugin accepts a version upload through the API, with the warning that members can lose the plugin through content scanning if it is not pinned. A member-owned plugin is out of the API's reach for uploads, and its owner stores new versions in claude.ai.